A developer building a coding tutor starts one container per student session on her own servers. She wants the smallest Python program to run inside it, without baking an API key into the image.

Claude Managed Agents self-hosted sandboxes (beta) support this with `EnvironmentWorker`, the SDK class that executes a session's tool calls. Its `handle_item()` services one already-claimed work item, reading forwarded `ANTHROPIC_*` variables. The client needs no credential because the worker uses the per-session work secret, `ANTHROPIC_WORK_SECRET`.

```python
import asyncio, contextlib, signal
from anthropic import AsyncAnthropic
from anthropic.lib.environments import EnvironmentWorker


async def main() -> None:
    async with AsyncAnthropic() as client:
        task = asyncio.create_task(EnvironmentWorker(client, workdir="/workspace").handle_item())
        loop = asyncio.get_running_loop()
        for signum in (signal.SIGINT, signal.SIGTERM):
            loop.add_signal_handler(signum, task.cancel)
        with contextlib.suppress(asyncio.CancelledError):
            await task


asyncio.run(main())
```

SIGINT and SIGTERM cancel the task, so a stopped container still uploads changed memory files. Suppressing `asyncio.CancelledError` lets the program finish without raising that exception.